Freezes in the Model Context Protocol (MCP) release cycle cover the scope of the specification release in preparation. Some proposals (SEPs) therefore follow a different path to taking effect: acceptance plus finished implementation requirements is enough for Process and Informational SEPs, and extensions publish on their own lifecycle. Their review by Core Maintainers is still timed to the window running from 6 months to 2.5 months before release. These rules belong to SEP-3398 (Release Cycle Updates), accepted 2026-10-14.